# A conversation about untrusted code on self-hosted Claude Managed Agents

Priya operates a self-hosted Claude Managed Agents deployment for internal engineers. Marco wants agents to run code from outside contributors on it.

**Marco:** The contributors' group can have the `user` role and the engineers keep `developer`. Isn't that enough?

**Priya:** That's the right pattern for separating callers inside one deployment: single sign-on on, groups mapped to `developer` or `user`, and the server API key left with administrators. But a role limits only the requests a caller sends with their own token. Code that the agent runs can call the server with whatever credential is in its sandbox.

**Marco:** Which credential worries you?

**Priya:** The environment key. It can read events and post tool results in every session in its environment. So each session runs in its own sandbox and the key stays out of that sandbox. The getting-started stack and the Kubernetes deployment stack both do that.

**Marco:** Then we're covered.

**Priya:** Only on that point. Trusted and untrusted code are different trust levels, and each level needs its own deployment, built the way we'd build one for a separate tenant: its own database, server API key, and workers. The same goes for workers that reach systems only some callers may use.

**Marco:** Both deployments would sign people in through our identity provider.

**Priya:** Yes, so each one gets `audiences` entries that the other doesn't list, and it refuses the other's tokens. In each deployment we give a role only to callers allowed at that level, and we set no `default_role`.